**Q: We listed our storage bucket as trusted for Claude Code auto mode. Does Claude now have free rein over it, deletes included?**

No, the allowance is narrower than that. When you list trusted domains, buckets, and services in the `autoMode.environment` setting, the auto mode classifier (the model that reviews Claude's actions in place of permission prompts) allows sending data to them by default. That covers data flow and nothing more. Destructive operations and credential operations on the same infrastructure aren't included, so uploading a file to the listed bucket falls under the allowance while deleting from it does not. Mass deletion on cloud storage, for instance, is among the actions the classifier blocks by default.